**Q: Our engineers file open source clearance requests as tickets. Can the claude-for-legal license review plug into that, or do we copy everything over by hand?**

Both routes exist. When the `oss-review` skill of Anthropic's `ip-legal` plugin is connected to Jira, Linear or Asana, it can monitor incoming OSS (open source software) requests and track clearance status across them. It can also respond with guidance directly in the ticket: flagging incomplete information, asking for the repo link, and returning the license-family classification. Without a connector, you paste the ticket or describe the request, and requests are handled one at a time. `CONNECTORS.md`, at the root of the anthropics/claude-for-legal repository, explains how to add a ticketing connector.